**Questions and answers: what Claude can do with Fantastical for Mac**

*Where is the plugin found?*
The Claude marketplace lists it under the name Fantastical, at claude.com/marketplace/plugins/fantastical.

*Which application does it work with?*
The marketplace listing names Fantastical for Mac.

*Is the plugin limited to reading?*
No. Besides reading events and tasks, it lets Claude create new items, make basic edits and delete items.

*How many tools does it provide?*
It provides five tools, meaning five named operations that Claude can use: `queryCalendars`, `queryCalendarItems`, `createCalendarItem`, `modifyCalendarItem` and `deleteCalendarItem`.

*How do the tool names line up with the described abilities?*
Going by the names alone, each ability in the description has a counterpart among the tools.

| Ability in the listing | Tool with the matching name |
|---|---|
| Read events and tasks | `queryCalendars`, `queryCalendarItems` |
| Create new items | `createCalendarItem` |
| Make basic edits | `modifyCalendarItem` |
| Delete items | `deleteCalendarItem` |

*Does the description cover tasks as well as events?*
It does for reading, where it names both "events and tasks". For creating and deleting, it uses the general word "items".

*How far does editing go?*
The listing's own phrase is "make basic edits", so the editing that the Fantastical plugin claims is basic editing.